# How to assess a Claude API feature before adopting it under Legacy ZDR

These steps are for an organization that believes it has legacy zero data retention (Legacy ZDR), the arrangement under which Anthropic does not store prompts and responses at rest after the response is returned, except where needed to comply with law or combat misuse.

1. **Confirm the arrangement.** Read your contract terms, or ask your Anthropic account representative whether Legacy ZDR is in place.

2. **Look up the feature's ZDR rating.** A rating of "Yes (qualified)" permits use under Legacy ZDR. Such a feature keeps a minimal, documented set of technical data and does not retain your prompts or Claude's outputs.

3. **Treat a "No" as your own decision.** Nothing blocks the request unless Anthropic's feature eligibility table says otherwise. Features rated "No" are stateful: the Batch API stores jobs, the Files API stores files, and code execution runs in persistent containers. Calling one moves that specific data outside Legacy ZDR and under the feature's documented retention policy.

4. **Write down what is kept and for how long.** For the code execution tool (`code_execution`), container data is retained for up to 30 days; the tool is rated "No" for Legacy ZDR, for Enterprise Frontier Safeguards (EFS) ZDR (in beta) and for HIPAA readiness. For Claude Managed Agents, sessions are stateful resources whose transcripts persist until you delete them. Managed Agents is not ZDR eligible unless it is self-hosted under Legacy ZDR.

5. **Plan for removal.** To discuss deletion options for data held by features that are not ZDR eligible, contact the account representative.